Recruiters at a staffing agency sometimes accept a job and then back out before their first day, leaving an unused invitation to Claude Enterprise. A developer wants a weekly job that finds such invitations and cancels them.

Admin API user management handles this with two scopes on an Enterprise Admin API key. `read:members` lists and looks up members and invites, and reads roles and their permissions. `write:members` creates and withdraws invites, changes member roles, removes members, and, in beta, signs members out everywhere.

The job lists invites and then withdraws some, so it needs both, because the write scope doesn't cover read endpoints:

```text
read:members
write:members
```

If the job later assigns the `managed` role, or assigns groups on an invite, it must also hold `write:rbac_groups`. Only the primary owner can select these scopes.